**If a tool is listed in `allowed_tools` in the Claude Agent SDK, it never asks the user for approval, correct? Mine writes files.**

Not on its own. According to the Claude Cookbook's guide to migrating from the OpenAI Agents SDK (March 9, 2026), `allowed_tools` is an allow-rule that makes a tool available to the agent. Whether the agent can call that tool without user approval depends on a separate `ClaudeAgentOptions` setting, `permission_mode`.

The guide draws the line by what the tool does. Read-only custom tools, such as a policy lookup, run freely by default. Tools that write files or run shell commands prompt unless you set `permission_mode="acceptEdits"` or `permission_mode="bypassPermissions"`. Since your tool writes files, expect a prompt unless one of those modes is set.